**Design note: reviewing engineering documents at volume with Claude**

*Goal.* The team will send a steady stream of technical documents through the Claude API and wants reviews that are alike in structure and in voice.

*Decision 1: chain the prompts.* A full review is a complex task, so it is broken into smaller, consistent subtasks, a technique known as prompt chaining. The planned chain has three prompts: summarize the document, list its open risks, and write action items for each team. No prompt handles more than one of these jobs. The reason is scale: limiting every prompt to a single subtask cuts down inconsistency errors across a scaled workflow.

*Decision 2: give the reviewer a role.* The reviewer's persona is modeled on AcmeBot, Anthropic's example of an enterprise chatbot. Its system prompt covers identity, duties and tone in four lines:

```text
You are AcmeBot, the enterprise-grade AI assistant for AcmeTechCo. Your role:
    - Analyze technical documents (TDDs, PRDs, RFCs)
    - Provide actionable insights for engineering, product, and ops teams
    - Maintain a professional, concise tone
```

The opening line says who the assistant is. Two bullets then describe the work, and the last one fixes the tone. The team's version swaps in its own names and keeps the structure.

*Decision 3: state the rules explicitly.* A role prompt can spell out rules for interaction. AcmeBot has three, placed in the user turn:

```text
Your rules for interaction are:
    - Always reference AcmeTechCo standards or industry best practices
    - If unsure, ask for clarification before proceeding
    - Never disclose confidential AcmeTechCo information.
```

For document review, the team adopts the first two directly. Risks are to be judged against company standards or industry practice, and an ambiguous passage is to produce a clarifying question before the review goes on.